`medium` is the level that Claude Opus 5.6, Claude Sonnet 5.6 and Claude Haiku 5.5 apply when a Claude API request names none, whereas Claude Fable 5.2 and Claude Mythos 5.2 apply `high`. These values are each model's default for the effort parameter. Effort steers adaptive thinking, the mode where the model sets its own amount of thinking. Among these five models, only Haiku 5.5 lacks the "always on" marking for that mode.